solstone's listing in the Claude marketplace describes the controls that come with its connector, which lets Claude work from a user's solstone personal journal. According to the listing, the user chooses what Claude can see, either all of the journal or just parts of it. It also says every request Claude makes shows up in the journal, and that the user can disconnect at any time.